**Chat refuses to start or continue on some 3P setups**

Users of Claude Desktop on third-party (3P) can find that the app neither opens a new Chat conversation nor resumes an old one, even one begun while Chat was allowed. This happens when `desktopHome` is unset, Unified Claude (the combined chat and task experience) is off, for example on some earlier versions, and Chat's own switch isn't on. That switch starts out off, and an admin enables Chat by setting it to `true`. Its name is `chatTabEnabled`.